Budget planning at a malware-triage startup stalls on one line. The product runs on Claude Fable 5.1, the team is curious about Claude Mythos 5.1, and nobody knows what it would cost or how to obtain it.

The cost line needs no new numbers. Claude Mythos 5.1 shares the pricing and specifications of Claude Fable 5.1 ($10 per million input tokens, $50 per million output tokens, a 1M-token context window, 128K max output) and offers the same capabilities.

Availability is the difference. Only organizations verified through one of Anthropic's verification programs can use Claude Mythos 5.1, and the Cyber Verification Program is one such program. The startup has two ways to request access: submit an application to whichever program covers its use case, or raise the request with its account team at Anthropic, AWS or Google Cloud.